A website builder has Claude write whole pages through a tool call, and the developer wants the preview to fill in while the tool's input is still arriving. For now the app shows a spinner. It runs on Claude Models on Google Cloud (Anthropic managed), which Anthropic operates.

Fine-grained tool streaming matches this goal, and it is supported on Claude Models on Google Cloud (Anthropic managed) with generally available status. The field associated with it is `eager_input_streaming`.

One caution applies on this platform. If a request that includes `eager_input_streaming` returns a 400, the remedy is to leave the field off. The developer can try the field with the builder's page-writing tool, check the response, and remove `eager_input_streaming` from subsequent requests if the 400 appears.